`ANTHROPIC_DEFAULT_HAIKU_MODEL` puts Claude Code's background tasks, such as session title generation, on Haiku when you use Amazon Bedrock. Its value must be a model ID that is available in your account. A Bash or Zsh example:

```bash
export ANTHROPIC_DEFAULT_HAIKU_MODEL='us.anthropic.claude-haiku-4-5-20251001-v1:0'
```

The `us.` portion is a cross-region inference profile prefix and may need adjusting for your setup.